**Q: I'm an admin. If I disable plugins on the claude.ai side for our organization, do they keep flowing into people's Claude Code anyway?**

No. When an organization turns off the **Plugins and skills** setting on claude.ai, plugins stop syncing from claude.ai to Claude Code. Normally a plugin turned on for a member's claude.ai account, including one the organization turns on for its members, also loads in Claude Code as `<name>@synced`. A separate control exists on the Claude Code side: setting `syncClaudeAiPlugins` to `false` in managed settings turns off every synced plugin in terminal sessions. For members whose claude.ai plugins stopped syncing without any change of their own, the **Plugins and skills** setting is one thing to check.